Tool search on the Claude API, where Claude discovers tools on demand instead of receiving every definition up front, becomes the recommended approach at 10 or more available tools. It is also recommended for a setup that aggregates multiple MCP servers (200+ tools). Under 10 tools, standard tool calling without search is the better fit. Tool count is only one signal, alongside others such as the token size of the definitions.